**Which value format each Claude Desktop on 3P location expects**

JSON values belong in two places for Claude Desktop on third-party (3P): the Linux configuration file and a bootstrap response. For a macOS profile or the Windows registry, an administrator may write any setting as a string, even one that is a boolean or an array. An exported profile may look different, because the app's export uses native types for booleans and integers, which the app also reads. In a profile these appear as `<true/>`, `<false/>`, and `<integer>`, and in the registry the native type is `REG_DWORD`.